Every Friday, a podcast network's tooling developer posts a digest to the team channel: who signed in to Claude, who started chats, which files were uploaded, which projects changed. She is tired of compiling it by hand, and she would also like it to cover the Claude Console organization behind the network's transcript-summarizing service.

The Compliance API Activity Feed supplies this material. It records who did what and when: authentication, chat creation, file uploads, project changes, administrative actions and similar resource events. Claude Console workloads and Claude API workloads authenticated with an API key expose their administrative and resource events in the feed too.

The digest can't quote conversations from it, because the feed doesn't capture prompt text or model responses inside chats or messages. Message bodies come from the chat and message endpoints with a Compliance Access Key carrying `read:compliance_user_data`, for Claude Enterprise content only.